**Every routed fetch fails once a rule names a site**

In Claude Desktop on third-party (3P), you may route Web Fetch through your own MCP server using `replacesBuiltinTools` and then find that all fetches fail, not only those to one domain. Look for a deny or ask rule that names a site, such as `WebFetch(domain:example.com)`. While a rule like that exists, your tool has to report the final address of the page it fetched. It does so in its structured content, under the name `destination_url`.